Lena maintains an admin tool for a game studio, and the tool authenticates with an OAuth token. Logging out artists works, but the request fails for the colleague whose role covers user management. Her tool calls Sign Out User in the Claude platform's beta organization Users API:

```
POST /v1/organizations/users/{user_id}/sign_out
```

The failure has HTTP status 403 and the error code `cannot_sign_out_privileged_member`. This error is about the OAuth token in use: it cannot sign out a membership admin, or a member whose roles grant owner, user management, or identity and access management. Her colleague's role grants user management, so he falls within that group. The accompanying `details` object has the type `BetaCannotSignOutPrivilegedMemberErrorDetails` and contains `error_code: "cannot_sign_out_privileged_member"`.